**What's the worst-case time for a revoked connect token to stop working on a Claude Enterprise MCP tunnel? I need a number for the incident timeline.**

Write down 1 hour as the worst case and about 5 minutes as the normal case. Revocation has two effects with different timing. A revoked connect token can't open new connections. Connections that were already open end within about 5 minutes or, during an outage of Anthropic's token check, within 1 hour.

Treat that interval as part of the exposure, because the token's holder can still take requests meant for your MCP servers until those connections end, though the token alone doesn't let them read the requests. Don't pause for the interval: continue with checking certificates and tokens and deploying new connect tokens.